**The `_archived_error` types in `anthropic_beta_deployments`**

`_archived_error` is the suffix of five error types in the `anthropic_beta_deployments` data source of the Anthropic Terraform provider (public beta). They appear under `items.paused_reason.error.error`, the attribute that holds the failed run's error when a deployment is paused, and they are five of the 14 read-only error attributes listed there.

```
items.paused_reason.error.error
  agent_archived_error
  environment_archived_error
  memory_store_archived_error
  vault_archived_error
  workspace_archived_error
```